While drawing a data-flow diagram for a recipe app, a developer reaches the box for scanned cookbook pages. The app uploads each scan to Anthropic once and reuses it across many Claude requests. She had labeled the box "nothing kept afterward" and wants to check that label before sharing the diagram with teammates.

The label is wrong for this feature. Her app uses the Files API, which stores an upload and returns a `file_id` that Messages requests refer to in place of the content. The Files API is not eligible for zero data retention (ZDR). An uploaded file is retained until it is explicitly deleted or reaches its configured expiration.

She relabels the box "stored, not ZDR eligible". To remove scans that the app has finished with, she adds a step that calls the Files API's delete operation. Deleting files is free.